Agents will soon call a language school's lesson-planning tool server, and its developer needs a standard way to publish which login server issues its tokens. The agents run in a self-hosted Claude Managed Agents deployment, which trades signed workload authorization grants for access tokens at an OAuth authorization server.

Her MCP server serves RFC 9728 metadata for this. It goes at the well-known address, and also at any `resource_metadata` address that the server gives in its `401` response. Neither address may redirect. With example URLs, the two values look like this:

```json
{
  "resource": "https://lessons.example.com/mcp",
  "authorization_servers": ["https://auth.example.com"]
}
```

`resource` is the URL that agents call. `authorization_servers` includes the authorization server's exact issuer URL, so she copies that value rather than retyping an approximation of it.